A `Skipped` step is what a Claude Code self-hosted runner posts to a session when the `checkout` hook, the script that replaces the built-in clone, fails for a repository the session only reads from. A repository added to a running session is one example. The runner skips that repository, tries to remove whatever the hook left at the checkout path, and continues with the remaining repositories. If skipping leaves the session with no repository at all, the runner fails the session anyway. Self-hosted environments are in public beta on Team and Enterprise plans.